**Q: My `Write(docs/**)` rule sat there for ages with no complaints from Claude Code, and I remember a "Mismatched parentheses" error that I never see now. Did something change?**

Both messages depend on the version. Before v2.1.210, Claude Code accepted `Write`, `NotebookEdit`, `MultiEdit`, and `Glob` permission rules with a path without any warning. Later versions warn that such a rule "is not matched by file permission checks", which look at `Edit` and `Read` rules only. For your rule, write `Edit(docs/**)`.

Before v2.1.260, Claude Code reported a rule with unmatched parentheses as `Mismatched parentheses`. Newer versions skip that rule and report it as a `Malformed Tool(content) rule`, listed in the invalid-settings dialog at interactive startup and in `claude doctor` output.